Protecting Anthropic's text watermark from a framework or client library takes two checks and one fix. First, review the library's settings. Second, inspect the request body that it sends to the Claude API. Then remove whichever of `temperature`, `top_p`, and `top_k` it sets. The procedure applies to Claude Opus 4.6, Claude Sonnet 4.6, Claude Opus 4.5, Claude Sonnet 4.5, Claude Haiku 4.5, and Claude Opus 3 (access on request), where a non-default value for any of these sampling parameters might yield text without the watermark that supported Claude models otherwise carry.